**I assume a scheduled review agent needs its own database to remember what it flagged last night. What should I store?**

With the approach in the Claude Cookbook recipe "Build a scheduled repository reviewer", you don't build a separate store for findings. The recipe uses resumed sessions, a Claude Agent SDK feature set through `ClaudeAgentOptions(resume=...)` in Python. A resumed session brings the whole prior pass along, so each run starts with the earlier findings and everything the reviewer read already loaded.

Resuming is one design choice among others. Some jobs are better served by a fresh session each time, and the recipe maps each choice to the jobs it fits.